# Merge or keep separate? Project choices in a Claude Desktop zip file import

When you import a Claude Desktop export zip file in Claude for Government, **Merge into existing** can appear in two places, and it does different things in each.

**Case 1: the project came from the web app.** If the web app import, which copies data from Claude for Government Web, already brought some of the zip file's projects to this computer, a dialog lists them after you click **Import as my own**. Choose **Merge into existing** here, so that you have each project once. Your answer covers every project listed. Where a file or the instructions differ, the zip file's version goes in a `From the imported file` folder inside the project's folder.

**Case 2: you created a project with the same name yourself.** The **Duplicates** step lists such a project after the import finishes.

| Button | Result in the **Duplicates** step |
| - | - |
| **Keep separate** | The imported project stays whole. |
| **Merge into existing** | The imported project's chats and memory move into yours. Its files are left in a folder outside your project, and its instructions are dropped if your project has its own. |

Choose **Keep separate** in this step to preserve the imported project's files and instructions together.

**Should you run both imports?** You can run the web app import on the new computer in addition to the zip file import. If you clicked **Import as my own**, a conversation that's in both imports appears once. The exception is a conversation that you continued on the old computer. It can show up twice, once as it was in the web app and once with your later messages.